A nightly job has an agent tidy a product catalogue, and the script must know when to exit. The developer moved to handling tool requests the moment they appear, and now wonders whether pauses mean anything at all. One draft quits at the first pause, while another never quits.

For Claude Managed Agents sessions with async tools, under which the agent keeps going while calls run, idle events are no longer the cue to answer calls, but they still decide when to stop reading. The check is called the idle-break gate, and async tools leave it unchanged. When a `session.status_idle` event comes with `requires_action`, the client keeps reading the stream. At any other idle, it stops. A stream that merely drops or closes with no error is a separate case, which calls for reconnecting and reading the event history.